# A hypothetical timeline of an open-ended siege run

This timeline follows an imagined run of `/math-proof:siege`, the multi-round skill in the math-proof plugin, on a task asking to strengthen a given work. The judge is the sub-agent that plans each round and keeps the numbered claims ledger, and a wave is one round's set of worker queries. The round numbers are illustrative.

**Round 1.** The judge writes exactly one [GOAL] line. Since this task fixes no claim, it picks one precise statement, the most significant result it judges the attempt can establish, and records it as OPEN. Had the problem posed a claim, the whole claim with all its parts would be the goal.

**Round 4.** A result file contains a complete written proof for the first time. In this same planning step the judge writes the "PROVED: [GOAL] …" line and composes the verify queries, so the line they certify is already numbered when their answers come back. New lines are numbered on from the last entry of DIR/ledger.md, in file order.

**Round 5.** The general case now looks within reach of the rounds that remain. The judge raises the goal with an OPEN [GOAL] line whose locator is round5_plan; a raise is never entered as PROVED. This round's wave counts as the first aimed at the raised goal. The judge could have declined, because its instructions call raising "a judgment, not a duty," and with nothing clearly more significant in reach it would conclude on the proved goal. No raise would be possible for a claim posed by the problem and proved as posed.

**Round 6.** The second wave targets the raised goal.

**Round 7.** Neither wave produced a proof or a new route to one, so the judge comes back to the goal proved in round 4 and concludes.